`time.Sleep`, and a channel send outside a `select`, are Important findings in non-test code under the rules in `REVIEW.md` of anthropics/anthropic-sdk-go, the Anthropic SDK for Go. A wait should use a timer in a `select` that also has a case for the context:

```go
select {
// case for the timer, or for the channel send
case <-ctx.Done():
}
```

A channel send belongs in a `select` with `ctx.Done()` too. The rules also flag `context.Background()` or `context.TODO()` in a function that has a `ctx`. Work that must outlive cancellation uses `context.WithoutCancel(ctx)`.